**Q: My Python code for Claude on Vertex AI assumes every reply is one chunk of text. If I switch on extended thinking, does the reply look the same, just smarter?**

No, the structure of the response changes. Without extended thinking, you send a user message containing a text block and Claude returns an assistant message containing a text block. With extended thinking enabled, the assistant message contains two distinct blocks:

- A thinking block that holds Claude's reasoning process.
- A text block that holds the final response.

The thinking block comes first. For a request such as "Write a short guide on recursion", you get the reasoning and then the guide itself. Code that expects a single text block has to handle both. When internal safety systems flag the reasoning, a `redacted_thinking` block appears instead of the raw thinking text.